**Field reference: one row of the Claude usage report**

The token endpoint of the Usage and Cost Analytics API, `GET /v1/organizations/analytics/usage`, divides each row into five counts. These are the quantities that Claude API cost levers act on.

| Field | What it counts |
|---|---|
| `uncached_input_tokens` | Uncached input |
| `cache_read_input_tokens` | Input read from the prompt cache |
| `cache_creation.ephemeral_5m_input_tokens` | Cache creation at the 5-minute duration |
| `cache_creation.ephemeral_1h_input_tokens` | Cache creation at the 1-hour duration |
| `output_tokens` | Output |

**What a row covers.** The query parameters set this. A daily profile per model uses `group_by[]=model`, `time_bucket_width=1d` and `limit=1000`, with `starting_at` and `ending_at` both placed on a UTC midnight. When `time_bucket_width` is left out, each model gets a single row for the entire range.

**Other groupings.** `group_by[]` also accepts dimensions that include `api_key_id`, `workspace_id`, `service_tier` and `context_window`. The first three of those are unavailable to a Claude Enterprise organization, which cannot split by key, workspace or service tier.

**What the rows answer.** Setting `cache_read_input_tokens` against `uncached_input_tokens` gives the cache hit rate that production traffic really achieves. For instance, a row with 2 million cache-read tokens beside 18 million uncached ones shows that little input is being served from the cache. Comparing the input fields with `output_tokens` gives the input/output balance. Grouping by `service_tier` shows how much traffic already uses the batch tier, and grouping by model, key or workspace shows where consumption concentrates.